**Is updating a Claude Tag credential a merge or a full replace?**

It depends on the field. In the Claude Tag API (beta, Claude Enterprise only), you update a Bundle credential with `POST /v1/organizations/claude_tag/bundles/{bundle_id}/credentials/{credential_id}`. Every field that you omit keeps its value. Fields that you send behave this way:

- `display_name` replaces the name.
- `allowed_hosts` and `path_prefixes` each replace the entire list, so include the existing entries that you want to keep.
- `auth` for a `bearer` or `basic` credential replaces the whole object.
- `auth` for a `gcp_service_account_key` or `oauth2_jwt_bearer` credential changes just the fields that you include, and `null` resets an optional field.

For example, sending a `bearer` credential's `auth` with one header leaves it with only that header.